A support operations manager at a software company suspects that half the skills his team attached to Claude in Slack sit idle, but he can only guess from what he happens to see in the channels he follows. He wants a count rather than an impression.

The Skills view in Claude Tag analytics, a beta that Anthropic announced on October 26, 2026, gives him that count. It shows how often Claude runs each skill attached in the organization's Slack channels, and it shows which attached skills go unused. Because the figures cover runs per skill, he can compare a busy skill with a quiet one directly instead of relying on the handful of conversations he reads himself.